**In my follow-up request, which parts cost budget: the old messages, the tool output, or both?**

Only the tool output and whatever Claude produces next. Under a Claude API task budget (`task_budget` in `output_config`, beta header `task-budgets-2026-03-13`, supported on models such as `claude-opus-5-6`), the earlier messages of the turn were already counted, and resending them is free as far as the budget goes. A newly appended block like this one is content Claude is reading for the first time:

```json
{
  "type": "tool_result",
  "tool_use_id": "toolu_01",
  "content": "<2,800 tokens of npm audit output>"
}
```

Those 2,800 tokens come off the countdown. So do the thinking, tool calls or text that Claude generates in reply. If that reply runs to 4,000 tokens, the request costs 6,800 in total.